To find out whether a Sign in with Claude integration (beta) works before publishing it, go through a real sign-in with an account from the OAuth app's **Test users** list, since a new app admits nobody else. Two checks make up the test. First, read the page where Claude asks the person to approve the sign-in: your app's name should appear there. Second, inspect the token response and confirm that it includes the field `id_token`.